**Q: The Compliance API page seems to have vanished from our organization's admin portal in Claude for Government. Are my old keys dead? A key I just made also looks different from the earlier ones.**

The page was changed and your keys are fine. Claude for Government release 2026.11.10.2 changed the organization admin portal's **Compliance API** page to **Admin API keys**, so look for it under that name. Existing keys kept working after the change, and the new page name is no reason to replace them. Keys created on the **Admin API keys** page start with a different prefix than the older ones, which explains the difference you noticed. If a script of yours recognizes keys by their prefix, check that it accepts the new one.